**Q: Any example of one person keeping a long-running Claude artifact just for their own work?**

An engineer on the Claude Code team who reviews a lot of critical changes keeps a personal review queue. As described in Kevin Martin's article "How the Claude Code team uses Artifacts" (December 16, 2026), the artifact lists every change waiting for that engineer's review and shows each change's before-and-after states, including small videos of the UX flows. Claude keeps it current with scheduled tasks (formerly routines, in research preview). The article counts it as a living artifact, the kind that is maintained and revisited over time.